# Worked example: adding up `usage` in a Claude Messages API response

Anthropic's API bills and rate-limits by token counts, and every Message from `POST /v1/messages` reports them in `usage`. Consider this excerpt, with illustrative numbers:

```json
{
  "input_tokens": 120,
  "cache_creation_input_tokens": 2000,
  "cache_read_input_tokens": 8000,
  "cache_creation": {
    "ephemeral_5m_input_tokens": 500,
    "ephemeral_1h_input_tokens": 1500
  },
  "output_tokens": 900,
  "output_tokens_details": {"thinking_tokens": 600},
  "inference_geo": null
}
```

**Total input.** The figure 120 is only one part. The request's total input is `input_tokens` plus `cache_creation_input_tokens` (tokens used to create the cache entry) plus `cache_read_input_tokens` (tokens read from the cache): 120 + 2,000 + 8,000 = 10,120.

**Cache writes by lifetime.** The `cache_creation` object breaks cached tokens down by TTL (time to live). Here 500 tokens created the 5 minute entry and 1,500 created the 1 hour entry. Each field defaults to 0, and the object itself may be null.

**Output.** Billing uses 900, because `output_tokens` is the inclusive, authoritative total. The `output_tokens_details` object is a read-only breakdown for observability. It shows that 600 of the 900 billed tokens went to internal reasoning, which may have been summarized before being returned. The 600 is not added on top, and 900 − 600 = 300 approximates the non-reasoning output.

**Region.** `inference_geo` is a string or null, and it gives the geographic region where inference was performed for the request.

None of these counts will match the visible request or response text one-to-one. Even an empty string reply has `output_tokens` above zero.